**What are the possible refresh outcomes in a credential validation?**

*I'm building a switch statement over `refresh.status` in the response from the Claude API's beta `mcp_oauth_validate` endpoint for vault credentials. Which cases do I need?*

There are four. `"succeeded"` means the token endpoint returned a new access token. `"failed"` means the token endpoint answered with an error response, with detail in `refresh.http_response`. `"connect_error"` means the token endpoint could not be reached because of a DNS, TLS or connection error. `"no_refresh_token"` means the credential has no refresh token stored, so no exchange was attempted. The `refresh` object itself can be null, so guard for that first. This field covers only the refresh; the overall verdict is the top-level `status`.